**Q: Which methods does `uiState` give a listener in the Claude Agent SDK email-agent demo?**

Two: `get` and `set`. The UI State and Components Specification for the email-agent demo (anthropics/claude-agent-sdk-demos) defines them on the TypeScript `ListenerContext`, the object that a listener (an event-triggered script) receives:

```typescript
uiState: {
  get<T>(stateId: string): Promise<T | null>;
  set<T>(stateId: string, data: T): Promise<void>;
};
```

`stateId` identifies one instance of persistent UI state, for example `"financial_dashboard"`. The generic `T` is your state type. `get` resolves to `null` when that state doesn't exist yet, so check the result before using it. `set` takes the entire state object and resolves with no value. Actions get these same two methods through `ActionContext`.